Whether a Zoom video session ends once the host leaves is controlled by `endSessionOnLeave`, and a pause ahead of joining automatically is set through `waitBeforeJoining`. Next to them sit `disableVideo`, `disableAudio`, `language` (for example `"en-US"`) and `dependentAssets` (for example `"Global"`). All six belong to the options object passed as the last argument of the `useSession` hook in the React package `@zoom/videosdk-react`.

```tsx
useSession(topic, token, userName, sessionPassword, sessionIdleTimeoutMins, {
  disableVideo: false,
  disableAudio: false,
  language: "en-US",
  dependentAssets: "Global",
  waitBeforeJoining: 0,
  endSessionOnLeave: false,
});
```